**Q: The cloud platform clients in the Claude SDKs move fields around before sending. Does that count as rewriting the user's request?**

A: The shared rules in the anthropic-sdk-rust CLAUDE.md treat it as mapping, not as rewriting the request. The protocol translation in question moves `model` into the URL, and puts `anthropic_version` and `anthropic_beta` into the body.

The same rules note that the platform clients each resolve credentials and translate requests, which makes them copies of one another. The file's general guidance on duplicated logic is that a fix to one copy goes to the others in the same PR.